**Several tool requests in one sampling response**

Asking for more than one tool call at a time is possible on the Claude, OpenAI and Gemini provider APIs. It is native for Claude (parallel tool use) and for Gemini (parallel function calls). OpenAI also offers parallel tool calls and turns them off when given `parallel_tool_calls: false`. Model Context Protocol (MCP) sampling represents such simultaneous requests as an array of `ToolUseContent` returned by the model. Sampling is MCP's route for servers to get generations via a client, and version 2026-07-28 deprecated it. It SHOULD NOT be newly adopted, and existing users SHOULD switch to provider APIs.